**Q: After I bumped our web search tool to a newer version, our Claude deployment in Microsoft Foundry (the kind hosted on Azure) began refusing requests. Aren't newer versions always accepted?**

Not on that hosting option. A Foundry deployment hosted on Azure, meaning inference runs on Azure infrastructure, supports only the basic version of each web tool:

- Web search: `web_search_20250305`
- Web fetch: `web_fetch_20250910`

Anything later produces `400 Bad Request` by design. Going back to those two versions fixes the rejection, but dynamic filtering, response inclusion, and cache bypass are then unavailable. If you upgraded to get one of those capabilities, create a deployment hosted on Anthropic, where the later versions are supported, and pass the new deployment's name in the `model` parameter.